# Support thread: a terminal user received more access than expected

**Question.** We run a self-hosted Claude Managed Agents server with single sign-on. Dana signs in through terminal login and belongs to the groups `staff-emea` and `ops-1`. We expected `user`, but she has `admin`. This is part of our `auth.issuers` entry:

```yaml
roles:
  - group: "staff-*"
    role: user
  - group: "ops-?"
    role: admin
login_client_id: terminal-app
```

**Reply.** Both pairs match her. A `group` value is an exact name or a pattern. In a pattern, `*` covers any run of characters, so `staff-*` matches `staff-emea`. The `?` covers one character, so `ops-?` matches `ops-1`. With several matches, the highest role wins, and here that is `admin`. Replace `ops-?` with the exact names of the groups that should administer the server.

**Question.** Could we drop `roles` and give everyone `user`?

**Reply.** An entry needs `roles`, `default_role`, or both, and neither has a default. An entry with only `default_role: user` is therefore allowed. That field supplies the role for callers whose groups match no pair, and its value is `admin`, `developer`, or `user`. Use it only if every person who can get a token for this audience should have access.

**Question.** Which scopes does her login request, and can a second issuer offer terminal login too?

**Reply.** Your entry leaves out `login_scopes`, so the login requests `[openid]`. To request other scopes, set `login_scopes`, which needs `login_client_id` alongside it. A second issuer cannot set `login_client_id`: the field, which holds the client ID of the application that terminal login uses, is limited to one issuer and has no default.